`project_status` and `project_name` are fields on rows from `/v1/organizations/analytics/projects`, the Claude Enterprise Analytics API endpoint for the new projects experience. `project_status` is `active` or `archived`, and it is `null` for a deleted project. `project_name` is `null` in three cases: a private project, a deleted project, or a project that has no name.